"Progress: [X/6] steps complete" is the line a user sees, together with an estimate of the time remaining, while a full clinical trial protocol is being generated. The six counted steps are Steps 0, 1, 2, 3, 4 and 5, taken in sequence. Any of them that the metadata records as finished is passed over with "✓ Step [X] already complete". These messages belong to the Full Workflow Logic of the clinical-trial-protocol-skill in anthropics/life-sciences.